Balanced books mean debits equal credits, and the TRES Finance plugin for Claude Code has Claude confirm this from the per-account totals on the Chart of Accounts Summary tab. The raw_data tab supplies the remaining checks: counts for each Configuration Status (Ready, Missing Account, Missing Fiat Value, others), a list of transactions marked "Missing Account", the number lacking a fiat value, and any TX Hash repeated with the same account, which signals a duplicate journal entry. The tres-report-analyzer playbook assigns this two-tab routine to the TRES ERP Pre-Sync report, `PRE_SYNC_JOURNAL`.